Delivering more food while overhead stays near 4% is one outcome that Anthropic reports for a nonprofit using Claude. What made it possible, according to Anthropic's customer case study, was lower operating costs. The nonprofit in question is Montgomery County Food Bank, a Texas organization whose staff of 46 uses Claude for work such as sourcing and fleet scheduling.